A bioinformatician put together a long list of test tasks for Claude, and Claude passed all of them. She felt reassured until she realized that a newer model could at best pass them all again, which would tell her nothing.

Her test has no room to register improvement. Claude Academy's beta course "AI Fluency for Scientists" gives three principles for a personal benchmark: build it from your own work, keep it small, and include items that Claude can't do yet. The items that Claude fails today are the ones that will show progress later. The course's benchmark has five items, and its drafting prompt includes this line:

```
Make at least two items hard enough that you would probably fail them today.
```

She should cut her list to five tasks from her real analyses, at least two of them likely failures.